Members of a Claude Enterprise organization with the HIPAA configuration applied cannot use Cowork in the Claude Desktop app until an Owner acts, because it is off by default. The Owner enables it in Organization settings > Cowork. Once it is enabled, members can process protected health information (PHI) with it, since the organization's Business Associate Agreement (BAA) with Anthropic covers Cowork in Claude Desktop under that configuration.